`updated_at` on a connector in the Claude Connectors API is an RFC 3339 datetime recording when the connector's name, URL or other settings last changed. Setting a tool restriction alone does not move it. Its companion `updated_by` is a `user_actor` (a member) or an `api_actor` (an Admin API key), and it is null until someone has changed the connector's own settings, or when the last change was Anthropic's. The API is in beta and restricted to Claude Enterprise organizations.